**One frame of reference for every point a desktop agent sends**

A single pixel grid describes every location Claude names while driving a desktop: the grid of the full screenshot that your code returns. A close-up leaves that grid in place, so points sent after one refer to the full image, not the magnified one. Models that support the beta computer toolset, `claude-opus-5-6` among them, express those locations in `coordinate`, `start_coordinate` and the two corners of a `zoom` `region`. The Python and TypeScript SDKs pass them unchanged to your `BetaAbstractComputerToolset20260801` subclass.